Claude Opus 4.6 outperformed other leading frontier models by 13–23% on intent adherence in the internal evaluations of Descript, the video editing company, and showed corresponding advantages on quality. Descript measured the result across 100+ real-world test cases. The company's "Do What I Asked" criterion, on which Opus 4.6 came out ahead, measures how well a model translates a user's creative intent into concrete editing actions.